An on-call engineer at a concert-ticketing company opens a slow request's trace and finds the seat lookups but no entry for the call to Claude. The support chat is still answering customers. The only recent change was an upgrade of the `anthropic` Python SDK from 0.x to 1.x.

The gap comes from how the monitoring hooks in. Tracing and APM (application performance monitoring) instrumentation often patches the `httpx` library. SDK 1.x uses `httpx2`, the maintained fork, so instrumentation that patches `httpx` silently stops seeing SDK traffic.

These names mark the setup code to review:

- `HTTPXClientInstrumentor` and `opentelemetry.instrumentation.httpx` for OpenTelemetry
- `HttpxIntegration` for Sentry

Because the loss raises no error, searching for those strings with `rg -n -F` belongs on the upgrade checklist, ahead of the deploy.